Two engineers at a logistics firm are writing MCP servers. Hana wraps a Kafka topic of shipment updates, and Piotr streams row changes from a database. Both need a bookmark so that an agent can pick up where it stopped, and both wonder whether they must convert their positions into some standard format.

No conversion is needed with the MCP Events extension (SEP-3415, created 2026-10-05). Its bookmark, the cursor, is opaque and defined by the server, so it can encode whatever the server needs: sequence numbers, timestamps or composite positions. Hana could expose partition offsets as cursors and provide exactly-once semantics within a partition. Piotr's change-data-capture server could use LSNs as cursors and guarantee causal ordering. Those guarantees would come from their own servers, since the extension does not mandate reliable, ordered delivery.